**What should I put in the prompts when trying out a workspace where EFS was turned on a minute ago? Does the content even matter?**

The content matters: use throwaway prompts with nothing sensitive in them, such as asking for a haiku about rain. On Claude Models on Google Cloud (Anthropic managed), a workspace newly set up with Enterprise Frontier Safeguards (EFS, in beta) may not be writing to your bucket yet. Until the bucket selection takes effect, Sealed Safety Data, which you assigned to your bucket under **Sealed Safety Data storage**, might be kept in Anthropic-managed storage instead.

Stay with harmless test requests until 10 minutes after the first new object arrives under `safeguards-data/slab/` in your organization's folder of the bucket. If another workspace already sends data to that bucket, ask your Anthropic account team before sending real traffic.